A successful response does not prove that all reasoning reached the model. Consider rolling a live Claude API conversation back one version: the API discards thinking blocks that the receiving model can't read, charges nothing for them, and completes the request normally. This is what happens on a switch from Claude Fable 5.2 back to Claude Fable 5.1, where the reasoning added by Claude Fable 5.2 is lost for those turns. The correct handling is to keep sending the full conversation across each switch, in either direction.